**Event name, matcher and `max_turns`: checks for a silent hook (Claude Agent SDK)**

The event name, the matcher and the `max_turns` limit are the three things to check when a Claude Agent SDK hook callback does not run. Event names are case-sensitive, so `PreToolUse` is correct and `preToolUse` is not. The matcher, a pattern the SDK tests against the event's target, has to fit the value that the event filters on, such as the tool name for `PreToolUse` or the agent type for `SubagentStop`. Finally, hooks may not fire once the agent has hit its `max_turns` limit.